Before rolling out Claude Desktop on third-party (3P) to a finance department's Windows machines, Ingrid drafts a prerequisites list. She has penciled in Windows Subsystem for Linux (WSL), assuming that an app which runs code in a sandbox must depend on it. A developer on her team even asked how to install the app inside his Linux distribution.

Ingrid can strike that line. Claude Desktop does not need WSL, and there is no installation path inside WSL, so everyone, including the developer, runs the Windows app. The sandbox for tasks, the VM where the agent runs code, uses the operating system's built-in virtualization. The readiness check verifies that virtualization, which makes it the item that belongs on her list.